**Q: The grading proposal in `/claude-api build-eval` looks obviously sensible. Can't the assistant just decide it's fine and carry on?**

No. The assistant's own judgment that a proposal is fine does not count as approval, and your silence doesn't either. The workflow has two sign-offs, one for the eval's inputs and one for its grading method, and both require a clear yes from you. They are also the only places where it waits for a written reply instead of a click. Other decisions arrive as multiple-choice questions through the `AskUserQuestion` tool, where that tool is available. If the grading method looks right to you, say so in a short message, and do the same when the inputs are proposed.